Before each release, a test suite for a community theater's ticketing chatbot sends Claude Opus 5.6 the same question twice. The long seating and refund policy is marked for reuse, and the developer wants the test to report whether reuse really happens. Comparing the wording of the two answers tells him nothing.

The response itself has the figures. After a request that uses prompt caching in the Anthropic PHP SDK, the `usage` object exposes `cacheCreationInputTokens` and `cacheReadInputTokens`. These are the two fields to check when verifying cache hits, so the test reads them after each call:

```php
$message = $client->messages->create(
    model: 'claude-opus-5-6',
    maxTokens: 16000,
    system: [
        ['type' => 'text', 'text' => $policy, 'cacheControl' => ['type' => 'ephemeral']],
    ],
    messages: [['role' => 'user', 'content' => 'Can I swap my seat?']],
);

echo $message->usage->cacheCreationInputTokens . "\n";
echo $message->usage->cacheReadInputTokens . "\n";
```